**Exercise: which commands does this validator let through?**

An application using Claude's bash tool (`bash_20250124`) can screen each requested command before running it. Predict the verdict of this Python function for the six inputs below.

```python
import shlex

ALLOWED_COMMANDS = {"ls", "cat", "echo", "pwd", "grep", "find", "wc", "head", "tail"}
SHELL_OPERATORS = {"&&", "||", "|", ";", "&", ">", "<", ">>"}


def validate_command(command):
    try:
        tokens = shlex.split(command)
    except ValueError:
        return False, "Could not parse command"

    if not tokens:
        return False, "Empty command"

    executable = tokens[0]
    if executable not in ALLOWED_COMMANDS:
        return False, f"Command '{executable}' is not in the allowlist"

    for token in tokens[1:]:
        if token in SHELL_OPERATORS or token.startswith(("$", "`")):
            return False, f"Shell operator '{token}' is not allowed"

    return True, None
```

1. `wc -l data.txt` passes, because `wc` is listed and no later token is an operator.
2. `pip install requests` fails, because the first token is not in the allowlist.
3. `ls && pwd` fails on the separate `&&` token.
4. `echo $HOME` fails, because a later token begins with `$`.
5. An empty string fails with "Empty command".
6. `cat data.txt|grep x` passes. The tokenizer keeps `data.txt|grep` as one token, so the pipe goes unnoticed.

Input 2 shows why the function uses an allowlist: an unlisted command is refused by default, whereas a blocklist misses whatever it did not anticipate.

Input 3 shows a cost. Spaced chaining, pipes and redirection appear in ordinary bash tool examples, and this function turns them all away. Each application has to decide which commands and operators it permits.

Input 6 shows the limit. A check like this catches obvious mistakes, but it enforces no boundary. Real control comes from isolation, with the entire session running in a container or a virtual machine.